**Q: My understanding is that with Anthropic's comps-analysis skill I name the peers, Claude builds the whole workbook, and I review it at the end. Is that the flow?**

A: No. The comps-analysis skill in anthropics/financial-services tells Claude not to build the entire sheet end-to-end and then present it. Claude is instructed to verify step by step with you so that errors are caught early. There are four checkpoints in a comparable company analysis. Claude shows the header layout before filling in data. It shows the block of raw inputs and confirms their sources and periods before building formulas. It shows the calculated margins and sanity-checks them with you before moving to valuation. Finally, it shows the valuation multiples and confirms they look reasonable before adding statistics.